Whether a run needs extra closing work depends on its final goal. If that goal was both proved and checked twice during the rounds, the ending is simple: the judge drafts a self-contained write-up, one worker checks it, and the judge finalizes. Otherwise revision passes and one last wave of full proof attempts are added ahead of finalization. Either way, a Status section states plainly what was proved and what was not. The write-up is `proof.md`, the final output of the math-proof plugin's siege skill.